**When auto mode blocks a command, is only that exact command off limits?**

*I've used Claude Code for a while, and I read a denial as "not this string". A different command that does the same thing seems like fair game for Claude. Right?*

No, the denial is meant to be read more broadly. In auto mode, a permission classifier reviews actions and can deny them. Claude Code 2.1.281, released September 23, 2026, improved the auto mode denial message so that Claude treats a denial as covering the outcome, not only the exact command that was denied.

Under that wording, a second command that reaches the same result falls within the original denial. The change was made to the message that Claude receives when auto mode denies something.